A line supervisor watches the same gauge every shift and still gets no warning before the product tears. On TAMKO Building Products' polyester mat line in Columbus, Kansas, the watched number was extrusion pressure, and a filament break stops the line. According to TAMKO CEO David Humphreys, AI showed that pressure was really an analog for polyester characteristics and other key factors. He said that in the year of his interview with Anthropic, Claude went a step further and found that a pump TAMKO already owned could serve as a real-time gauge of polyester viscosity. Read that way, the pump gives the plant about an hour of warning before a break, using equipment that was already installed.